Omni Analytics claims in its Claude Marketplace listing that it increases agent efficiency. The reason it gives is reuse: Claude draws on the metrics and joins already defined in the organization's Omni semantic model instead of compiling every query from scratch. Omni is an AI analytics platform built on a governed semantic layer, and the semantic model serves as Claude's knowledge of the organization's data.